**How do I give the Computer Toolset Quickstart a task? I assume `--help` prints usage in both languages.**

Only the Python script answers `--help` itself. In the Computer Toolset Quickstart from anthropics/claude-quickstarts, the whole command line is the task that goes to the model:

```bash
python run.py "Open a terminal, run date, and tell me today's date and time zone"     # Python
npm run start -- "Open a terminal, run date, and tell me today's date and time zone"  # TypeScript
```

The TypeScript script, `run.ts`, reads no options at all, so even `--help` is passed to the model as the task. The Python script, `run.py`, handles `--help` on its own.